Before rewriting a shared set of instructions, Oluwaseun, who manages a game studio's internal tools, wants to know which Slack spaces will be affected.

Claude Tag's beta organization API answers with List Bundle Targets. A Bundle holds instructions and grants for Claude sessions, and a Bundle Target records one attachment of that Bundle to a Slack channel or Slack workspace:

```
GET /v1/organizations/claude_tag/bundles/{bundle_id}/targets
```

The response lists the channels and workspaces the Bundle is attached to, newest first by `created_at`.

The list has a boundary Oluwaseun should keep in mind. It includes only channels and workspaces that the organization owns. If the Bundle is attached to anything else, no Bundle Target exists for that attachment, so it does not show up. A workspace entry also stands for more than one place, since a Bundle attached to a workspace can be used in every channel in it.